`didn't run a shell command that reads piped text` is a message that comes from a skill or command in Claude Code. The fix has two parts: pipe nothing into Claude Code, and type only arguments you trust after the command name.

```bash
claude -p "/<name> <arguments>"
```

Here `<name>` is the skill or command and `<arguments>` is the text you supply.